**Q: I'm fairly new to MCP and writing my first server in Python. A colleague told me to make it "stateless", but I'm not sure what that means in code. Is there a switch somewhere?**

There is. In the Model Context Protocol Python SDK, you turn on stateless mode with this setting:

```python
stateless_http=True
```

"Stateless" here means that the server does not generate a session ID, the value carried in the `Mcp-Session-Id` header. SEP-2567 (Sessionless MCP via Explicit State Handles, created 2026-03-11) cites `stateless_http=True` as the Python form of the mode. Your colleague's advice matches that proposal, which makes running without session IDs the only option for servers that speak the protocol version it introduces.